An IT administrator at a beverage company gets a request from the planning team, who want a plugin that lets Claude answer questions about their forecasts and stock. Before setting it up, he wants to know what else has to be in place and which server the plugin talks to.

The plugin is TrueGradient Planning Analysis, a set of five skills in the Claude plugin marketplace for demand, supply and inventory questions. Its listing names one prerequisite: it requires the TrueGradient connector, and that connector is published in Claude's connector directory, so the directory is where he finds it.

The list of what the plugin includes also answers his server question. Alongside the five skills is a connection named Truegradient, and it connects to `mcp-server.truegradient.ai`.